A portfolio manager read an early summary of one part of a trial forecast and noted a finding. More research has come in since, and he fears the rewrite quietly dropped or reversed what he relied on.

Anthropic's Clinical Trial Forecast skill (repository anthropics/life-sciences) has a rule for this in its integrator prompt, which instructs the agent that rewrites a report section's synthesis, or cited summary, in `knowledge/{{section}}.md`. The rule reads: "Preserve every established fact and citation from the previous version unless a new source contradicts it (then say so explicitly)."

The default is that earlier facts and their citations carry forward through the rewrite. The one exception is a contradiction from a new source, and then the agent must state the contradiction openly. If the agent follows the prompt, the manager's finding is either still there with its citation or accompanied by a statement of the conflict.